The head pharmacist's assistant at a mail-order supplement shop tweaks Claude's channel instructions in Slack whenever the product range changes. The developer currently copies each tweak into Terraform by hand so that the next run doesn't undo it.

The undoing is expected behavior for Claude Tag, a beta for Claude Enterprise organizations. With the `anthropics/anthropic` provider, the next apply reverts edits made in claude.ai or Slack to `enabled`, `instructions`, `model`, `environment_id` or `guest_policy`. A declared setting is restored, and an omitted one is cleared.

To let edits to one setting survive, name it in the resource's `lifecycle` block:

```hcl
lifecycle {
  ignore_changes = [settings.instructions]
}
```

The other four settings are still reverted. This protection doesn't cover the first apply, which still clears an omitted setting, so import the channel first to keep what it stores.